Suppose you added an MCP server to Claude Code and later realize it should reach a different set of people or projects. The scope picked at add time (local, user or project) stays fixed for that entry. The way to switch is to take the entry out and then run `claude mcp add` again with the new `--scope` value. Taking it out is the job of `claude mcp remove`, shown here for a user-scope server called `rooms`:

```bash
claude mcp remove rooms --scope user
```